"Open build, reviewed spread" is the governance posture that Pluto, the Claude Academy example company, applies to most groups in its Claude Enterprise deployment. Members build freely and share within their own group, and a reviewer looks at anything going beyond it. This lets the four ordinary units spread what works. The exception is the regulated Payments & Trust function, which is approve-first so that its customizations do not become a security escalation.